**Anthropic Terraform provider: beta announcement**

The Anthropic Terraform provider is Anthropic's official provider for Terraform, and it lets users manage Claude Platform resources as code. Anthropic announced it in the Claude changelog on Dec 3, 2026, in an entry titled "Manage the Claude Platform with Terraform". That entry stated that the provider was now available in beta. Anthropic noted that resource types and arguments can change while the beta lasts.